**Q: I assume each Bedrock memory store I create with Anthropic's Terraform provider needs a unique name, like most cloud resources. Correct?**

No. Names on the `anthropic_beta_bedrock_memory_store` resource don't have to be unique, so two stores can share one. The rules that do apply to `name` are that it is a string 1 to 255 characters long and contains no control characters.

It is also the resource's only required argument; everything else is optional or read-only. Keep in mind that the name has an audience beyond you: the agent sees it in any session that attaches the store, which is a named container for agent memories on Amazon Bedrock.